A Business Associate Agreement (BAA) with Anthropic is the first of the requirements for HIPAA readiness, Anthropic's arrangement for protected health information, on Claude in Microsoft Foundry. The second is the HIPAA configuration, which must be enabled on the Azure subscription and is requested through the Anthropic account team. Foundry has two hosting options, Hosted on Azure and Hosted on Anthropic, and deployments hosted on Azure carry a third requirement: a BAA with Microsoft.